**What does `67% (2/3)` mean in a single cell of the hillclimb report?**

That cell is showing a rep-level pass rate. A rep is one repetition of an eval case for a given variant. In the hillclimb eval report, `report.html`, a binary metric run with `reps > 1` displays the share of reps that passed, so `67% (2/3)` says that two of the three repetitions passed. Float metrics use another format, `mean ± sd`, the mean and the standard deviation. The underlying data in the hillclimb state schema (v2) is the list of `RepResult` objects under `examples[].results`, each with its own `scores` keyed by metric id.